Jonas maintains a server that reports ski lift wait times. While moving it to the newest protocol revision, he keeps returning just his data object on success and wants to know what else a successful reply has to carry.

In the Model Context Protocol (MCP) specification version 2026-07-28, the message sent when an operation completes successfully is a result response:

```typescript
{
  jsonrpc: "2.0";
  id: string | number;
  result: {
    resultType: string;
    [key: string]: unknown;
  };
}
```

It MUST include the same ID as the request it answers, and it MUST include a `result` field. The `result` MAY follow any JSON object structure, but it MUST include `resultType`, a string that indicates the type of result. Jonas copies the request's `id` into the reply and sets `resultType` to `"complete"` when the result holds the final content.